Scope is step 1 of 5 in `/claude-api preserved-thinking-migration`, a subcommand of the `claude-api` skill in Claude Code. It checks whether your integration is affected by preserved thinking, the rule that a `thinking` block is valid only while the `system` prompt, `tools`, and earlier messages are unchanged. After that check, Scope sends three test requests to confirm that the API reports a deliberate edit. These are real Messages API requests at the model's normal rates, sent once you approve the stated cost.